Embedding video, alone or mixed with text and images, points to one Voyage AI model: `voyage-multimodal-3.5`, billed as the first production-grade model for video embeddings. Because it belongs to the multimodal family, the method to use is `multimodal_embed()` and not `embed()`. Vectors can have 256, 512, 1024, or 2048 dimensions, 1024 being the default, and the model works within a 32,000-token context.